`tasksMarkedDone`, `tasksDisqualified`, `tasksOpen` and `tasksAssigned` are the task metrics in the Common Room plugin's manager-report skill. The first two count segment tasks a rep completed or disqualified, and they group by `rep`, `team`, `segment` or pairs of these. The second two count tasks assigned now, taken from the latest daily snapshot. Those snapshot metrics group only by `rep` or `team`, and they take `time.asOf`. The skill's team snapshot queries `tasksOpen` this way for today and again for a week ago to show the change:

```
tasksOpen by ["rep"], time.asOf
```